A consultant juggles three client codebases, and when she looks at her remote sessions on claude.ai/code she can't tell which is which. Since Claude Code 2.1.69, the Remote Control commands take an optional name that sets a custom session title, and that title is visible in claude.ai/code. Inside a session she writes the name after the slash command:

```
/remote-control My Project
```

When starting from the shell with `claude remote-control`, she passes it with the `--name` flag:

```
claude remote-control --name "My Project"
```

The argument is optional, so both commands still run without it. Giving each client's session its own title lets her pick the right one from the list.